**Q: My MCP tool returned `isError: true`, so I mark its task as `failed`. That's the obvious mapping, right?**

No, that mapping is prohibited. SEP-2663, the Model Context Protocol Tasks Extension (created 2026-04-27), says the `failed` status MUST NOT represent non-JSON-RPC errors, and it names a tool result that completed with `isError: true` as an example.

An error that lives within a protocol method's result MUST use the `completed` status, with the error details in the task's `result` field. The rule maintains a strong separation between protocol-level faults, which use `failed`, and all other faults.

This describes the design as accepted when the SEP reached Final status. Later protocol changes are found in the current MCP specification.